**Can a credit retry keep its own `fallbacks` as a safety net?**

*I'm redeeming a fallback credit token after Claude refused. I'd like to leave `fallbacks` in, and maybe tidy up the request while I'm at it.*

Take `fallbacks` out. A retry that you write yourself must drop that field whenever it sends a fallback credit token. Hold back on the tidying too: the retry is matched against the refused request, so change only what the rules on fields that must match allow. Small edits can break the match. Removing earlier `thinking` blocks fails it, and so does adding `thinking: {"type": "adaptive"}` on the retry alone. The target must also be a permitted fallback model of the Claude model you first requested.